A general counsel receives a lawsuit about a deal that closed years ago and asks whether the other side simply waited too long. Two entries in the claim-chart skill's element templates, part of the litigation-legal plugin in Anthropic's claude-for-legal repository, bear on the question. The baseline statute of limitations defense has three elements: the applicable limitations period for the claim; accrual of the claim on a specific date, with any discovery-rule or tolling analysis; and filing of the complaint after the period ran. Laches, an equitable defense, has two baseline elements: unreasonable delay by the plaintiff in asserting the claim, and prejudice to the defendant caused by the delay. The first calls for dates and a period, while the second calls for evidence of prejudice. Both lists are baselines that the controlling pattern jury instruction or statute overrides.